**Latest release of Claude's text editor tool**

*Newest version of the Claude text editor tool? And is it a big jump from the one before?*

The most recent entry in the change log is `text_editor_20250728`, released on July 28, 2025, and it was a small step. It fixed some issues and added `max_characters`, an optional parameter that controls truncation when Claude views large files. In every other respect it was identical to `text_editor_20250429`. This Python SDK call to the Messages API uses it with Claude Opus 5.6:

```python
client = anthropic.Anthropic()

response = client.messages.create(
    model="claude-opus-5-6",
    max_tokens=1024,
    tools=[
        {
            "type": "text_editor_20250728",
            "name": "str_replace_based_edit_tool",
            "max_characters": 10000,
        }
    ],
    messages=[{"role": "user", "content": "Add docstrings to utils/helpers.py."}],
)
```

`max_characters` works only with `text_editor_20250728` and later versions.